**Sending a function's output back to Claude**

Once an application has run a function that Claude requested, such as computing an insurance quote, two messages join the conversation history in order. The first preserves Claude's entire response, and the second has the `user` role and holds the output. Anthropic's Python chatbot example for the Claude API uses these shapes:

```python
{"role": "assistant", "content": response_message.content}
{"role": "user", "content": [{"type": "tool_result", "tool_use_id": tool_use_id, "content": f"{result}"}]}
```

To link the output to the request, `tool_use_id` copies the `id` from Claude's `tool_use` block. The block inside the user message is called a `tool_result`.